A contractor has inherited a warehouse inventory system written in Java by people who left years ago. Before changing one method, she needs to know what calls it, where a certain class is defined, and how a very long file is organized. She works in Claude Code and wants help finding her way around.

Three navigation features of the Java LSP (Eclipse JDT.LS) plugin match those questions: type search, call hierarchy, and code outline. Type search is for locating the class, call hierarchy for tracing the calls around the method, and code outline for seeing the structure of the file. The plugin, listed on the Claude marketplace as `jdtls-lsp`, gets these features by integrating the Eclipse JDT Language Server with Claude Code. That server activates automatically when she works with `.java` files after the plugin is installed.